**Two of our TypeScript services call Claude on Amazon Bedrock, one via `bedrock-mantle` and one via `bedrock-runtime`. Do they need separate npm packages?**

One package covers both services:

```bash
npm install @anthropic-ai/bedrock-sdk
```

What differs is the client that each service uses, and the Bedrock endpoint decides it. The service that targets the `bedrock-mantle` endpoint uses `AnthropicBedrockMantle`. The service that calls Bedrock's `InvokeModel` API on the `bedrock-runtime` endpoint uses `AnthropicBedrock`.

Don't confuse this package with `@anthropic-ai/aws-sdk`. That one provides the beta `AnthropicAws` client for Claude Platform on AWS, which is a separate platform integration in the Anthropic TypeScript SDK.